Two colleagues pairing on a web app notice that the small button for returning to the newest message gives different advice on their screens. Mei, on a Mac, is told to click or use `Fn+↓`, and she wonders whether her installation is broken.

It isn't. In Claude Code's fullscreen rendering, a research-preview mode, the `Jump to bottom` button appears while the conversation is scrolled up, and its keyboard hint reflects what the keyboard can actually send. On macOS it suggests clicking, or `Fn+↓` to scroll, because `Ctrl+End` doesn't reach Claude Code from a Mac keyboard.

If Mei rebinds the `scroll:bottom` action to a chord of her own, the button displays that chord on every platform. On a terminal too narrow for the full label, the button shortens the hint instead of wrapping onto the transcript row underneath.